The event named `workflow_run.created` tells a Claude Managed Agents (beta) client what a workflow run is as it begins: its name, its description, and its phases (named stages of the work). A workflow run executes a program that the agent wrote to run many agents. If those details reveal a run you never approved, or you want any run to stop, ask the agent to stop it.